`moved` and `removed` blocks let you refactor an Anthropic Terraform provider configuration without archiving resources. A `moved` block changes a resource's address. A `removed` block stops Terraform from managing a resource, and it should contain this setting:

```hcl
lifecycle {
  destroy = false
}
```

A related setting, `lifecycle { prevent_destroy = true }`, belongs on any resource that a mistaken plan must never archive.